**Input document for an eval case: trace file or results row? (claude-api skill format)**

Results row. In the claude-api skill's eval format, an artifact that a case consumes, such as a PDF or image given to the app, goes in an `attachments` array on that case's `results.jsonl` row:

```json
"attachments": [{"kind":"pdf","ref":"baseline/inputs/case_3.pdf","alt":"source doc"}]
```

The full report viewer renders it above the first user turn of the transcript. The lite report renders no artifacts, so there you open the file by its path. Write `ref` relative to the flow root, the `.claude/hillclimb/<flow>/` directory. Trace turns are where output artifacts go, meaning the files that the app produced during the run.